**The four disable variables in Claude Code's managed `env` for Claude for Government**

`CLAUDE_CODE_DISABLE_NONESSENTIAL_TRAFFIC`, `DISABLE_TELEMETRY`, `DISABLE_ERROR_REPORTING`, and `CLAUDE_CODE_DISABLE_OFFICIAL_MARKETPLACE_AUTOINSTALL` are required variables, each set to `"1"`. Together they keep these off from Claude Code's first launch: the release-notes download, update checks, automatic setup of the official plugin marketplace, and usage telemetry and error reporting to Anthropic. All stay off after sign-in. They belong in the device's managed settings because the organization's Claude for Government settings arrive only once a user has signed in.

```json
"CLAUDE_CODE_DISABLE_NONESSENTIAL_TRAFFIC": "1",
"DISABLE_TELEMETRY": "1",
"DISABLE_ERROR_REPORTING": "1",
"CLAUDE_CODE_DISABLE_OFFICIAL_MARKETPLACE_AUTOINSTALL": "1"
```